A sales development rep at a logistics software company has a short list of operations managers she would like to reach, but she has only their names and employers. She also wants the final list in a file she can open in a spreadsheet.

FullEnrich, a plugin listed in the Claude marketplace, covers this sequence. It lets her find B2B (business-to-business) contacts and companies from within Claude, then enrich the contacts she selects, meaning add their work emails and phone numbers. The results can be exported as CSV or JSON, and CSV suits her spreadsheet.

One detail affects how she treats the phone column. FullEnrich's phone results can include personal mobile numbers associated with business professionals, so a number on her list is not necessarily an office line.